Mid-Ohio Food Collective, which makes the FreshTrak platform for pantries and food banks, cut onboarding and training time for its partner food banks by 50% with Claude, according to Anthropic's case study. At the time the case study was written, the Food Collective was also bringing on five more of the country's largest food banks. Both results appear in the case study's list of what the organization did with Claude.